**What you still receive if streaming output stays off**

An application that needs only finished output can run the Claude Agent SDK without `include_partial_messages` (Python) or `includePartialMessages` (TypeScript). Session initialization is still reported through `SystemMessage`, finished content blocks come as `AssistantMessage`, and the final result comes as `ResultMessage`. A compact boundary message also appears when conversation history gets compacted. The one thing such an application never sees is the type that wraps raw API events, `StreamEvent`.